Before a research group's current Claude Team plan can receive discounted scientist pricing, its eligibility has to be proven, and nothing else in the process comes ahead of that. A principal investigator who manages a standard Team plan and wants the Claude Team plan for scientists rates ($0 Standard seats, $15 Premium seats per user per month) therefore starts by finishing the application flow, which is found at claude.ai/labs-verification/attestation.